**Plugin security scanning** is the setting that turns on automated security scanning for custom Skills in claude.ai and Claude Cowork. Claude Enterprise organizations find it in claude.ai on the Policy settings page, under **Organization settings**. An organization that has scanning available should turn it on. The scan works as a complement to the manual review checklist for Agent Skills and does not replace that checklist.